**Q: New to this. When the Zoom Video SDK docs say "raw data," what am I actually getting?**

You get media that is uncompressed and unprocessed. The Zoom plugin's Linux Video SDK guide, part of Anthropic's knowledge-work-plugins repository, lists three kinds. Video arrives in YUV420 format, also called I420, with the Y, U and V planes kept separate: Y holds brightness, and U and V hold color. Audio arrives as raw PCM 16-bit samples. Share data comes in YUV420, the same format as video. On Linux this matters more than on other platforms, because the Raw Data Pipe that delivers these video frames is the only way to render there.